**Decision guide: which AI School by MakeBox component fits the request**

AI School by MakeBox, a plugin in the Claude marketplace, divides its work among named components. Its listing states what each one does and when it is meant to be used, so a learner's request can be matched to a component.

**The person is new and wants to learn.** Someone who wants to learn to work with AI, Codex, Claude, agents, MCP, SaaS or automations fits `school-mentor`. This component onboards the learner to the school and then guides them along their personal learning path.

**The learner wants study material.** A request for a lesson, the next step or an exercise belongs to `lesson-navigator`, which finds, opens and works through the school's lessons. The same component handles marking a lesson done, and it records completion after the learner confirms.

**The learner wants to build something.** Setting up a project folder or writing an AGENTS.md file calls for `project-starter`. It helps a learner begin their own AI project, supplying a Markdown project structure and copyable prompts from the school.

**The learner wants a person's answer.** A question for the human teacher goes through `mentor-requests`. Checking for replies and adding details to an existing request go there too, because this component prepares, opens, follows up and closes a learner's requests to the AI School by MakeBox teacher.